**Limited-access betas on Claude Models on Google Cloud (Anthropic managed)**

Access to certain beta features is restricted to selected organizations. On Claude Models on Google Cloud (Anthropic managed), the organization that matters is the new Anthropic organization that account setup creates for your Google Cloud project. It is separate from any Anthropic organization your company already has, and it needs its own access to a restricted beta before it can use that feature.